A museum's audio-guide tool drafts exhibit captions and was just pointed at Claude Opus 5.5. Its old switch for skipping the model's reasoning now produces a 400 from the Claude API:

```
"thinking.type.disabled" is not supported for this model. ...
```

Claude Opus 5.5 rejects `thinking: {type: "disabled"}` at every effort level. It also rejects `{type: "enabled", budget_tokens: N}`, in which case the message names `"thinking.type.enabled"`. The fix is to leave `thinking` out of the request body and lower `output_config.effort`:

```json
{
  "model": "claude-opus-5-5",
  "max_tokens": 1024,
  "output_config": {"effort": "low"},
  "messages": [{"role": "user", "content": "Write a caption for the bronze sundial."}]
}
```

If the museum later tries Fable 5/5.1/5.2 or Mythos 5/5.1/5.2, an explicit `disabled` is a 400 there at any effort too, and the remedy is to omit the `thinking` param entirely.